A Model Context Protocol (MCP) contributor might want to talk through SDK or tooling work, join a Working or Interest Group conversation, get onboarding and contribution guidance, find office hours and maintainer availability, or take part in open engagement and collaborative development. All of these happen in the public channels of the MCP Discord server, which serves contributors and is not intended for general support. SEP-994, created on 2025-07-17, makes public channels the default there.